9360 is the usable width of a Letter-size page with 1-inch margins, expressed in the unit that the `docx` JavaScript library uses for table widths. An inch in that unit is 1440. According to `docx-js.md`, the docx skill tutorial in the resume-generator demo of anthropics/claude-agent-sdk-demos, the unit is twentieths of a point and is called DXA. Two columns that fill such a page add up to the full figure:

```javascript
columnWidths: [4680, 4680] // values in DXA
```